# Reading a trace: one streamed turn with the browser toolset

This trace is from an application that streams Claude Messages API responses and declares `browser_toolset_20260801`, a client toolset whose member tools the application executes. The member `javascript_exec` is disabled in `configs`.

| Order | Block | `toolset_name` | `name` |
| --- | --- | --- | --- |
| 1 | `tool_use` | `browser` | `screenshot` |
| 2 | `tool_use` | `browser` | `javascript_exec` |

**Why the rows have two identifiers.** A member call puts the member in `name` and the toolset, `computer` or `browser`, in `toolset_name`. The handler lookup uses both, since `screenshot` exists in both toolsets and a custom tool could reuse a member's name. The `input` object carries the member's parameters directly, so there is no `action` field to inspect.

**Why the order column matters.** Multiple member calls in the same turn make up a batch action, and the application runs them in sequence.

**What row 2 gets.** Disabling a member removes it from the tools Claude receives, while unlisted members keep their defaults. If Claude names the disabled member anyway, the application answers with an error `tool_result`. Results for members echo `toolset_name`, and results for other tools don't.

**Why each input appeared at once.** A streamed member's `input` arrives as one complete `input_json_delta`. Sending the `fine-grained-tool-streaming-2025-05-14` beta header returns an `invalid_request_error`.

**Why `screenshot` wasn't forced.** A `tool_choice` of type `tool` that names a member or the toolset gets that same error. The usable types are `auto`, `any` and `none`.